Deepak recorded a short animated clip of his seating-chart tool in action and planned a second set of phone-sized images. The tool is an MCP App, a remote MCP server that surfaces interactive UI, and he is submitting it to the Claude Connectors Directory.

The listing's carousel doesn't accept video or GIF, and it needs no separate mobile assets because one batch covers all surfaces. What he should prepare instead:

* 3–5 screenshots in PNG format
* each at least 1000px wide, in any aspect ratio
* each cropped to the app response only, with the prompt left out of the image
* the prompt text for every screenshot, provided separately

He takes four wide PNG captures of seating charts, crops away the chat message above each, and notes which prompt produced which image.